A platform administrator keeps getting tickets saying Claude Code's Remote Control won't start, and she wants a checklist of causes. Remote Control needs a session that talks to the Anthropic API directly, and four setups route it elsewhere:

- A `CLAUDE_CODE_USE_*` provider variable, such as `CLAUDE_CODE_USE_BEDROCK` for Amazon Bedrock or `CLAUDE_CODE_USE_VERTEX` for Google Cloud's Agent Platform.
- `ANTHROPIC_BASE_URL` pointing at a host other than `api.anthropic.com`. Before v2.1.196, this didn't block Remote Control.
- `ANTHROPIC_UNIX_SOCKET` being set, which sends requests through a local socket.
- An enterprise cloud gateway sign-in made through `/login`.

The first three involve a variable that can be unset. The cloud gateway sign-in is different: it doesn't support Remote Control and has no variable to unset. From v2.1.219, the error's second sentence names the cause.